The `grep` and `read` entries of `tools.agent_toolset_20260401.configs` belong to `anthropic_beta_bedrock_agent`, the Anthropic Terraform provider's resource for a Managed Agents agent on Amazon Bedrock. `configs` is the list of per-tool configuration overrides. Both entries have the same shape: an optional Boolean called `enabled` and an optional `permission_policy` object. Neither entry has any other attribute.

```terraform
tools = [{
  agent_toolset_20260401 = {
    configs = [
      { grep = { enabled = true, permission_policy = { always_allow = {} } } },
      { read = { enabled = true, permission_policy = { always_ask = {} } } }
    ]
  }
}]
```